Underscores count as hyphens in custom header names on self-hosted Claude Managed Agents 0.20.0, a change from how 0.18.0 treated them. Two names that once looked distinct can therefore become duplicates, and one of the pair has to go. A name can also turn into a reserved one, as `x_api_key` does by becoming `x-api-key`, and then it must be removed. Either situation prevents the server from starting. Review the names listed under `inference.headers`.